An IT lead at an architecture firm kept a wiki page listing the internal systems the firm trusted and the actions it didn't want taken, and staff pasted it into sessions by hand. She wanted that guidance set once, centrally.

For third-party deployments, Claude Desktop v6.28899.2 (2026-11-19) added `autoModeRules`. It tells Auto mode, the mode in which a safety check decides on actions, what an organization trusts and what to block or allow, in both Cowork and Code.

Three cautions apply. A model applies these rules, so a block isn't guaranteed. Each list should start with `$defaults` to keep the built-in rules. A malformed value turns Auto mode off until it is fixed, so if Auto mode disappears right after an edit, the lead should look at the value first.